**Minimum Claude Code version for fast mode on Google Cloud?**

Claude Code 2.1.322. Anthropic's changelog entry of November 10, 2026 says to update to version 2.1.322 or later to get fast mode on Google Cloud with Claude Fable 5.2. If your Claude Code is on an earlier release, update it first. From 2.1.322 onward, fast mode is supported for Claude Fable 5.2 in Google Cloud's Global, US, and EU regions, and Claude Code drops back to standard speed if Google Cloud refuses fast mode.